**We run Managed Agents on Claude Platform on AWS. Our deployment shows as active, but every scheduled trigger logs `session_creation_rejected_error`. I thought a retired model would pause it?**

On Claude Platform on AWS, a retired model doesn't pause a scheduled deployment (beta). The deployment remains active, and each scheduled trigger records another `session_creation_rejected_error` run until you fix it. Two steps are needed. First, make the agent changes that take it off the retired model. Second, update the deployment and pass the same agent ID again in `agent` (`Agent` in C# and Go), because a deployment stays on its existing agent version until you move it to the latest. If the deployment has async tools enabled, note that a session unable to use them produces the same error type.